# Design Note: Showing Claude User Profiles in a Reseller's Admin Screen

**Context.** Our platform resells Claude access to other companies. The Claude API represents each entity a platform serves, whether a resold-to company or an end-user of the platform's product, as a user profile. The beta endpoint `GET /v1/user_profiles/{user_profile_id}` returns it as a `BetaUserProfile` object. The admin screen displays that object.

**Which identifier to store.** A sample profile contains two identifiers. The top-level `id` looks like `uprof_011CZkZCu8hGbp5mYRQgUmz9`, and `reference_id` inside `external_user_details` looks like `"user_12345"`. We store `id` with each customer, because `id` is the value that a Messages, Message Batches or token counting request sends in the `anthropic-user-profile-id` header to be attributed to that entity.

**Details panel.** This panel renders `external_user_details`. The sample has seven fields: `account_status` (`"active"`), `country` (`"US"`), `entity_type` (`"business"`), `onboarded_at` (a timestamp), `reference_id`, `email_hash` and `name_hash`. The last two are null in the sample, so the panel must handle null values.

**Programs panel.** This panel renders `programs`, which looks like this in the sample:

```json
"programs": {
  "cyber": {
    "requirements": null,
    "status": "active",
    "tiers": {
      "a": { "status": "inactive" },
      "b": { "status": "inactive" },
      "c": { "status": "inactive" }
    }
  },
  "efs": null
}
```

The `cyber` entry has a `status`, and tiers `a`, `b` and `c` each carry another. The panel shows all four separately, since the sample has them differing. It also allows for a whole entry being null, as `efs` is, and for a null `requirements` value.